When a school, or a service provider acting for one, holds education records, FERPA comes into play and a Data Processing Agreement has extra work to do. It should handle state student-privacy analogs such as IL SOPPA, CA SOPIPA and NY Ed Law 2-d, carry parental consent through the agreement, and use a "school official" / directory-information framing that fits 34 C.F.R. § 99.31. Those requirements are set out in dpa-review, the agreement-review skill of the privacy-legal plugin that Anthropic publishes in its claude-for-legal repository.